Opening a first draft of a debt validation letter, a consumer clinic student finds bracketed notes scattered through the text and wonders whether they all call for the same work. They don't. The `/legal-clinic:draft` skill, part of Anthropic's claude-for-legal repository, uses three kinds of inline flags:

- `[FACT NEEDED: ...]` means that the document needs a fact the case notes don't have.
- `[VERIFY: ...]` marks a legal or factual assertion that needs checking before filing.
- `[UNCERTAIN: ...]` means that the skill is genuinely unsure and says so rather than guessing.

The first kind sends him to collect information, and the second sends him to check something already written. A missing-fact flag can also say where to look, as in the skill's own immigration example:

```
[FACT NEEDED: client's entry date — get from I-94 or ask client]
```